**Questions and Answers: Comparing Places with the Tomorrow.io Weather MCP App**

*What does this app do?*
The Tomorrow.io Weather MCP App, which appears in the Claude marketplace and is also described as Tomorrow.io Weather Widgets, shows interactive widgets inside Claude conversations. They cover weather, air quality, pollen, and wildfire risk, with live forecasts and conditions for any location.

*Can it put the weather of several cities next to each other?*
Yes. The Multi-Location Weather widget takes up to 6 cities and shows their current conditions side by side.

*Is there an equivalent for air quality?*
Multi-Location Air Quality does that job, comparing the Air Quality Index (AQI) for up to 6 locations.

*Does wildfire information also cover more than one place?*
It does. The Fire Risk Index widget spans up to 6 locations and reports two things: wildfire danger, given as the Fire Weather Index, and wind conditions.

*What tools does the app expose?*
There are nine. Four have `aqi` in their names: `tio_mcp_apps_show_aqi_6`, `tio_mcp_apps_show_aqi_mini`, `tio_mcp_apps_show_aqi_pollen`, and `tio_mcp_apps_show_aqi_pollutant`. The other five are `tio_mcp_apps_list_widgets`, `tio_mcp_apps_show_current_6`, `tio_mcp_apps_show_fire`, `tio_mcp_apps_show_summary`, and `tio_mcp_apps_show_upcoming`.